# How to fix a Building blocks step that won't run

Building blocks is a code-along in Anthropic's `cwc-workshops` repository, which holds materials from the Code with Claude workshops. It has six short Python programs, each a single file written against the plain Messages API. Setup happens once and needs Python 3.10 or newer:

```bash
git clone https://github.com/anthropics/cwc-workshops
cd cwc-workshops/building-blocks
python3 -m venv .venv && source .venv/bin/activate
pip install -r requirements.txt
export ANTHROPIC_API_KEY=<your workshop key>
python check.py
```

`check.py` should print three lines that start with `ok`. If something is wrong, it tells you what to do. The code-along's README names three failures and gives a fix for each.

**You see `authentication_error`.** The API key isn't exported in the shell you are using. Export it in that shell and run the step again:

```bash
export ANTHROPIC_API_KEY=<your workshop key>
```

**`check.py` says your SDK is too old.** Upgrade the Anthropic SDK with pip:

```bash
pip install -U anthropic
```

**You are rate limited on shared wifi.** The README's advice is to wait ten seconds, then run the same program again.

Only the first two cases call for a change to your setup: the shell in one, the installed package in the other. The rate limit calls for a short pause and a retry. If a fix puts you behind the group, you can skip ahead, because every step in the code-along stands alone.